A bug ticket at a coworking space operator reads: "Every Anthropic event shows the lowest urgency. Sorting by urgency does nothing." The developer who picks it up finds that the converter is working as intended.

Anthropic's mapping of Security posture activities from the Compliance API to the Open Cybersecurity Schema Framework (OCSF) 1.6.0 sets `severity_id` to `1` (Informational) on every event, whatever the activity describes:

```json
"severity_id": 1
```

The field is not used to rank these events. Priority belongs to alerts, and an alert's priority is set in the detection rule that raises it. To make certain events stand out for the team, the developer leaves `severity_id` at `1` in the mapping step, writes a detection rule that matches those events, and assigns the priority in that rule.